**Worked example: a provider with no published spec**

Suppose a team maintains a provider service that has no published OpenAPI spec, and some Pact consumer tests already exist for it. The team uses Swagger Contract Testing, a plugin from the Claude marketplace. This example matches each need to the part of the plugin whose description fits it.

*The team needs a spec.* Because none exists, `oas-generator` applies. This skill uses ripwire to generate an OpenAPI 3.x YAML spec from the provider codebase. Had the service been event-driven, the counterpart skill `asyncapi-generator` would fit: it also uses ripwire when there is no spec, and its output is an AsyncAPI 3.x YAML spec drawn from the service codebase.

*The team wants to know whether the API matches its spec.* The `drift-testing` skill verifies API implementations against OpenAPI specifications by means of the Drift CLI. Catching spec drift is one stated purpose, and supporting Bi-Directional Contract Testing (BDCT) is another.

*The team asks what its current tests miss.* The `pact-coverage` skill runs a check on the existing Pact consumer tests. It identifies the API operations, status codes, request body required fields and response body required fields that those tests do not exercise.

*The team decides to implement BDCT in full.* For that request there is `bdct-tester`, described as an agentic BDCT driver. It is the agent to invoke for an end-to-end BDCT flow, and it generates high-coverage consumer Pact tests along the way.